**One of my users is getting a new laptop and wants to carry her Claude Desktop history over. I set `exportEnabled` to true, but nothing happened. What did I miss?**

Check `claudeAiImport.enabled`, because the export subfield has no effect unless `enabled` is also `true`. Both default to `false`.

Claude Desktop v1.32352.0 (2026-08-17) added `claudeAiImport.exportEnabled` as a boolean subfield in managed configuration, so confirm the app version too. It lets users export the computer's chats, Cowork tasks and Code sessions as a zip, from Settings > Import & export. Another install can then import that zip.

In JSON configuration, set the pair together:

```json
{
  "claudeAiImport": {
    "enabled": true,
    "exportEnabled": true
  }
}
```